**Q: I was planning to put our Claude apps gateway on a public URL so people can reach it from anywhere. SSO protects it, so that's fine, right?**

No. Claude Code's `/login` command refuses a gateway on a public address, whatever sign-in you have in front of it. The reason is that the Claude apps gateway, the self-hosted service between Claude Code and your model provider, is trusted to push settings to clients, and those settings can run commands on developer machines.

Deploy it on your private network instead. Put it behind an internal load balancer or a VPN, and give it a hostname that resolves to private IPs only. One exception exists: if your internal network is numbered from public IPv4 space that your organization owns, you can declare those blocks so that `/login` accepts a gateway there.